**Letting a reviewer see rendered HTML from a model**

Sometimes a reviewer wants to see a model's HTML as it renders and not as text. A page written by hand for a `claude-api` skill eval or hillclimb has one way to offer that. The generator script first escapes the HTML as it would any attribute value, then places the result in the `srcdoc` of an `<iframe>` whose `sandbox` attribute carries no `allow-` flags.

```html
<iframe sandbox="" srcdoc="&lt;table&gt;&lt;tr&gt;&lt;td&gt;1&lt;/td&gt;&lt;/tr&gt;&lt;/table&gt;"></iframe>
```